A tabletop-miniatures shop has a painting-advice assistant. Each Claude API request begins with identical instructions and an identical paint catalog, and ends with the customer's own question. The developer wants to know how much he could save by not paying full price for the repeated part.

Prompt caching is the fit. Its savings ceiling, the most it could save, covers the would-be prefix: input that is shared and byte-stable across requests. Here that is the instructions and the catalog, provided they do not change by a single byte. The customer's question is unique and stays outside. He takes the spend on the prefix and reprices it at the cache-read rate, and the difference is the ceiling. Cache reads cost a fraction of base input, and the fraction differs by model, so he must look up the rate for the model in use on the Pricing page.